Which repeated patterns in a team's use of Claude would be worth packaging as shared skills? Where do sessions hit friction, how much does the work cost, and what work is actually getting done? Anthropic built one feature to address all four of these questions for Enterprise admins. Announced in beta on September 10, 2026, it is named smart reports.